**I've dug through the settings in Claude Code Desktop and can't find a toggle for the iOS simulator view. What slash command turns it on?**

You don't need a command or a setting. The iOS Simulator pane, the public beta feature on macOS that streams your app's simulated device screen next to the conversation, opens by itself in Claude Code Desktop. It appears when Claude builds, installs, launches, or checks your app in a simulator. As long as your Mac meets the pane's requirements, including Xcode with the iOS platform installed, ask Claude to run your app in the simulator and the pane will open automatically.